**Our shared uploader gzips JSON, stamps a `pipeline_version` field on it, and encrypts with a team-specific key. OK for Safety Case responses?**

All three behaviors break the rules, so bypass that uploader. Enterprise Frontier Safeguards (beta) accepts a response file only when it meets these conditions, among others:

- It's plain JSON of at most 256 kB, with no byte order mark.
- No key appears twice.
- It uses the bucket's default encryption.
- Its fields come only from `schema_version`, `case_id`, `submitted_at`, `determination`, `policy_categories`, and `verdicts`.

Compressed output isn't plain JSON, `pipeline_version` is outside the allowed six, and a separate key departs from the default encryption. Anthropic won't report any of these problems, so test what actually lands in `review-responses/`.